**Worked Example: Three Barriers in the Classroom**

RileyBot, an AI learning assistant for K-12 (school-age) students that runs on Claude, removes three common learning barriers according to Anthropic's case study. They are fear of asking questions, waiting for teacher assistance, and the need for personalized support. Each appears below as a classroom situation.

**Situation 1: the answer did not help.** A student raises a hand, hears the teacher's answer, and still does not understand. Adam Webster, RileyBot's architect, said that raising a hand a second time can feel incredibly daunting. "With RileyBot, you can ask again without judgment," he said. "Eventually you understand, and that's huge for kids."

**Situation 2: the teacher is busy.** While a teacher helps one student, three others might be stuck waiting. In Webster's account, the teacher now tells those three to get started with RileyBot and promises to come back. On returning, the teacher hears, "we're okay; we sorted it ourselves." The students feel amazing, Webster said, because they were in control of solving the problem, even though RileyBot helped. RileyBot is set up to guide students toward an answer instead of just supplying it.

**Situation 3: the usual explanation does not fit.** One student with dyscalculia, a math learning disability, struggled with a concept until RileyBot explained it with building blocks instead of numbers. The student said, "my teacher's been trying to explain this to me for a month, but this is the first time I've understood it."

Behind RileyBot's tailored help is its integration with school management systems. That link tells it each student's age, classes, teachers and learning needs, which lets Claude in RileyBot give age-appropriate responses and accommodate those needs.